**Q: How do I get several colors out of chartkit, and can they be shades of one brand color?**

Use `palette(n, base)`, one of the chartkit primitives in the graphing skill of Anthropic's claude-tag-data-viz plugin. It returns `n` colors, and the `base` argument decides where they come from. Without a base, it cycles through the default series. Given a single hex color, it builds a ramp from that color, which covers your case of shades derived from one brand color. Given a list of colors, it cycles through that list. The skill tells Claude to pass brand colors through `palette(base=...)` or to use them directly in the plot.